**Why no more than five tools come back from one search**

When a Claude Agent SDK agent looks through a large catalog for a capability it has not loaded yet, a single search brings back five tools at most under the default behavior. These are the most relevant matches for the query, and there can be fewer than five. The number is the default result count of tool search, which loads definitions on demand rather than upfront.